**We'd like only our pilot group to sign in to Microsoft 365 through Claude. I locked down "M365 MCP Server for Claude" in Entra. Am I finished?**

You're halfway there. Claude's Microsoft 365 connector has two enterprise applications, M365 MCP Server for Claude and M365 MCP Client for Claude, and both have to be restricted to the same set of authorized people.

The procedure is identical for each. In the Microsoft Entra admin center at entra.microsoft.com, open the enterprise application, go to Properties, and set "Assignment required?" to "Yes." Then, under Users and groups, add the specific users or groups who should have access. In your case, run through those steps again on M365 MCP Client for Claude and assign the same pilot group you gave the server app.